Account setup for Claude Models on Google Cloud (Anthropic managed), the Claude API that Anthropic runs and you reach through a Google Cloud project, has three prerequisites:

- On the billing account: permission to purchase in Google Cloud Marketplace.
- On the project: permission to enable services.
- An IAM role that lets you open the Claude Console, which the fourth and last setup step requires. Among the three predefined roles, only `roles/claude.admin` on the project allows this.